**I keep reading about Managed Agents deployments but can't picture one. Could someone show a concrete case?**

Anthropic's example response for the Claude API's List Deployments endpoint (`GET /v1/deployments`, Managed Agents beta) contains a deployment named "Daily order report". It runs every weekday morning and compiles the previous day's orders into a report. The instruction sits in the deployment's `initial_events` field, which holds one event of type `user.message`:

```json
"initial_events": [
  {
    "content": [
      {
        "text": "Compile yesterday's orders into report.md.",
        "type": "text"
      }
    ],
    "type": "user.message"
  }
]
```

The message content is a single `text` block asking for the orders to be compiled into `report.md`.